No file is read, written, moved or removed until your own code acts on a request from Claude. That arrangement puts every protective check in your hands: rejecting paths that escape the `/memories` directory, watching for URL-encoded traversal sequences like `%2e%2e%2f`, and limiting how large a file may grow. Claude only asks for operations and reads the result text you return. This division of work defines the Claude API memory tool (`memory_20250818`), and it makes security around memory files the developer's job.